**Q: The legal-builder-hub plugin already updates skills from their repositories, so I'm honestly puzzled. Why make authors add separate freshness dates on top of that?**

Tracking commits does not reveal whether the law has moved on. The freshness guide for legal-builder-hub, in Anthropic's claude-for-legal repository, explains that a skill last touched two years ago can keep shipping a retired regulation. Its files stay byte-identical, so to a commit-based updater they look current forever.

The guide also points to timing. The harm lands when the user invokes the skill and relies on the stale content. It does not land at install, when the user read a warning that they have since forgotten. Freshness fields in `SKILL.md` frontmatter, such as `last_verified` and `freshness_window`, let authors declare when the bundled references were last confirmed and how long that confirmation holds.